Suppose Anthropic's safety systems flag content from a Claude deployment hosted on Azure in Microsoft Foundry. That flagged content is kept on Azure infrastructure, where Anthropic also processes prompts and completions, so that Anthropic can review it; it falls under retained content. A safety classifier score is treated differently. It contains no prompt or completion, so it is stored on Anthropic's systems outside Azure, alongside identifiers and usage and billing data. Records of that kind are called operational data.